**Questions and answers: The AI customer service pilot in Anthropic's retail guide**

*What does the pilot cover?*
In Anthropic's Enterprise AI Transformation Guide for Retail, virtual assistants take on routine customer inquiries. These are order tracking and status, product information and sizing guidance, store locations and inventory availability, return policies and initiation, account management, and gift card inquiries.

*What happens to difficult cases?*
Complex issues route to human agents.

*Why does the guide say this pilot builds operational confidence?*
It gives two reasons. The assistants handle informational queries and do not touch transactions, inventory or pricing systems. Customers also choose to engage, rather than seeing their channels replaced.

*What value does the guide claim?*
Service teams reduce call volume for routine inquiries while offering 24/7 availability and instant responses. Representatives spend their time on complex, high-value interactions. The systems scale during Black Friday and holiday peaks with no added temporary headcount.

*How should a retailer learn from the pilot once it ends?*
The guide calls for a post-mortem after every pilot, this one included. Beyond the quantitative results, the team gathers qualitative insights such as benefits that users found unexpectedly, friction points that emerged in practice, and workarounds invented when the technology did not quite fit a workflow. Technical review looks at reliability, integration, data quality surprises and infrastructure needs that appeared only under real-world conditions. The team also investigates why some groups adopted the technology and others resisted, then documents everything systematically as the basis for scaling successful pilots.